`client.skills.retrieve()` takes a `skill_id` and returns the details of that single Agent Skill on Claude Platform. In the Python SDK, the result includes `display_name`, `latest_version_id` (the ID of the Skill's latest version) and `created_at` (when the Skill was created). The example looks up a custom Skill, one uploaded to the workspace.

```python
client = anthropic.Anthropic()

skill = client.skills.retrieve(skill_id="skill_01AbCdEfGhIjKlMnOpQrStUv")
print(skill.display_name, skill.latest_version_id, skill.created_at)
```